On his second day at a new job, Yusuf clones the team repository and finds a checked-in file that lists the project's MCP (Model Context Protocol) servers. He wants to explore those servers in the MCP Inspector, but he does not want a stray change to the file showing up in his first commit.

The Inspector offers two flags for loading a server file, and `--config` is the right one here. It guarantees that the Inspector will not touch the file. `--catalog` is the wrong fit, since it treats the path as the Inspector's own writable list.

```bash
mcp-inspector --config ./mcp-servers.json
```

The same choice applies to any file Yusuf did not write himself, such as a coworker's file or one belonging to a client application. The path must exist, because `--config` errors on a missing file.